A veterinary scheduling company has a chat command that staff use to request access to internal projects. Requests for the Claude-powered reminder project still land in an admin's inbox, and the team wants an approval to grant access directly.

The project lives in a workspace, and the Admin API can add an organization member to it. This Python SDK example authenticates with an `org:admin` access token in `ANTHROPIC_AUTH_TOKEN`. `ANTHROPIC_API_KEY` must be unset first, since the SDK sends the API key when both exist.

```python
import anthropic

client = anthropic.Anthropic()

member = client.organization.workspaces.members.add(
    "wrkspc_01JwQvzr7rXLA5AGx3HKfFUJ",
    user_id="user_01WxYzAbCdEfGhJkMnPqRsTu",
    workspace_role="workspace_developer",
)

print(f"user_id: {member.user_id}")
print(f"workspace_role: {member.workspace_role}")
```

The workspace ID is the positional argument, while the user and role go in as keywords. The result's `user_id` and `workspace_role` can feed the confirmation message.